**Reaching platform.ankra.app from Claude**

Building, shipping and operating Kubernetes on the Ankra platform from Claude involves a connector that points at `platform.ankra.app`. Through it, Claude is connected to Ankra's MCP server, which is a hosted server. The connector carries the name Ankra, and so does the plugin that includes it, which is listed in the Claude marketplace.